**Getting better text out of a slide deck than extraction gives**

Normal PDF text extraction, with a package such as PyPDF, is often a poor choice for slide decks because so much of their information sits in charts and graphs. A much higher quality text version comes from having a model look at the slides. The Claude Cookbook does this with Claude's vision capabilities, calling `claude-sonnet-5-5` on the Claude API with the deck as a PDF.